**Q: Someone changed one of our trusted identity providers in Anthropic and I'd like to find out who and when. Does the Terraform provider expose that kind of history?**

The `anthropic_federation_issuer` data source in the Anthropic Terraform provider records three timestamps and three actor IDs, all read-only Strings. The timestamps are `created_at`, `updated_at` (the last update) and `archived_at`. The matching actor attributes are `created_by_actor_id`, `updated_by_actor_id` and `archived_by_actor_id`, and each holds the tagged ID, prefixed `user_` or `svac_`, of the actor responsible.

```hcl
data "anthropic_federation_issuer" "example" {
  federation_issuer_id = var.federation_issuer_id
}

output "last_updated_by" {
  value = data.anthropic_federation_issuer.example.updated_by_actor_id
}
```

For your case, `updated_at` and `updated_by_actor_id` describe the most recent update to the issuer.